**Name uniqueness for skills, commands and agents**

Component names in a Plugins API upload (Claude Enterprise only) must be unique within their kind: no two skills, no two commands and no two agents can share a name. For a command or agent stored in a subfolder of `commands/` or `agents/`, the subfolder forms part of the name. That rule has one exception, which is a file or subfolder that the manifest, `.claude-plugin/plugin.json`, names directly. A duplicate causes the upload to be refused with `400`.